**My manager wants a chart of our eval scores, and the report I got from the claude-api skill has none. I figured I'd swap `report.html` for my own dashboard. Fine?**

Build the dashboard, but leave the report where it is. In the claude-api skill's build-eval workflow, a view that the deliverable doesn't show goes on an extra page beside `report.html` and never replaces it. This comes up mostly with the lite report from `build-report-lite.mjs`, a static page with a per-variant summary, a sortable per-case table and trace links, but no charts. A chart, a diff shown on the page, or a dashboard are all typical extras for it. The workflow builds such a page when someone asks for it and doesn't offer one unprompted.